**Preserved thinking: five ways to lose it without an error**

Preserved thinking, available on Claude models such as `claude-fable-5-1` and `claude-haiku-5-5`, can disappear from a Claude API conversation while no error is raised. The causes are the `"drop_block"` value of `prefix_mismatch_behavior`, a batch item, a model switch, a move to another account, and code that sends no thinking back. With the beta header `thinking-binding-controls-2026-08-01`, the first four each leave an entry. The fifth leaves none, so detect it by confirming that your requests contain `thinking` blocks.